The savings on a Claude API cost shortlist must never total more than the bill itself. Suppose deleting reference material ranks above prompt caching when each is sized in isolation. Deletion keeps its full figure, and caching loses the part that came from those same tokens. The standalone figures set the ranking, and the reduction follows it. This procedure, compute unconditionally, rank, then deflate each ceiling for overlap with higher-ranked levers, prevents double counting.